A developer at a science newsletter builds an assistant on Claude through Google Cloud's Vertex AI. Readers keep asking about the latest quantum computing developments, and every week she pastes fresh articles into the prompt by hand so the answers stay current.

Claude's built-in web search tool replaces that routine. It lets Claude search the internet for current or specialized information in order to answer a user's question. When her server sends a question about recent quantum computing work, Claude can search the web and answer from the results it finds.

She enables the tool with a small Python schema and adds it to the tools list of her request:

```python
web_search_schema = {
    "type": "web_search_20250305",
    "name": "web_search",
    "max_uses": 5
}
```

The `max_uses` value limits how many searches Claude can perform.